Matter workspaces in the commercial-legal plugin of Anthropic's claude-for-legal repository are off by default. A matter workspace isolates one client's or engagement's context from the others. In-house users never see the feature and run at practice level only. Workspaces get turned on in one of two ways: during cold-start, the plugin's first-run interview, for users in private practice, or by editing `## Matter workspaces` in the practice-level CLAUDE.md, the file that holds the practice profile.